Create Federation Rule and List Federation Rules are two beta Claude API operations that share one path and differ by HTTP method:

```
POST /v1/organizations/federation_rules
GET /v1/organizations/federation_rules
```

`POST` creates a federation rule for the organization, and `GET` lists the organization's federation rules. Both require an OAuth access token with the `org:admin` scope, obtained from `ant auth login --scope org:admin` or a workload identity federation rule. Neither accepts an Admin API key.